**First step: a message to the Anthropic account team**

Contacting the Anthropic account team was how an organization requested access to an offering announced on November 12, 2026. The request suited a company that wanted to run the complete Managed Agents service on infrastructure it operated, and to keep its agents, sessions, and session history there too. The name to mention in that conversation was self-hosted Claude Managed Agents.